**My team wants Claude to read from our inventory system. People keep telling me to "build an MCP server," but our users only ever talk about "connectors." Are those two separate things I have to build?**

No, you build one thing. An MCP (Model Context Protocol) server is the service that gives Claude access to your product or your data, in your case the inventory system. "Connector" is how that same server appears to the people who use Claude. As the developer you think of it as an MCP server that you write, while your users see a connector in Claude. Once the server exists and someone has connected it, Claude has a route to your inventory data through it.